Nomvula's Java weather server works when a desktop app launches it as a local program, but she now wants a version reached over HTTP, and one that offers more than callable functions. She is looking for working code to study. The `starter-webflux-server` example in the spring-projects/spring-ai-examples repository, under `model-context-protocol/weather/starter-webflux-server`, shows how to create an HTTP-based Model Context Protocol (MCP) server with the WebFlux starter.

It demonstrates defining and registering all three MCP capability types through Spring Boot auto-configuration: Tools (functions the LLM can call, with user approval), Resources (file-like data that clients can read) and Prompts (pre-written templates for specific tasks). To serve it over Streamable HTTP, she sets `spring.ai.mcp.server.protocol=STREAMABLE`.